**If the number is correct, why shouldn't Claude just type it into the cell of the LBO model?**

Because the model then doesn't update when inputs change. Anthropic's lbo-model skill, in the model-builder plugin of the financial-services repository, lists hardcoding calculated values among its common errors, and its fix is to always use formulas that reference source cells. In openpyxl, the Python library the skill uses for standalone .xlsx files, that looks like this:

```python
cell.value = "=B5*B6"   # formula string
# not: cell.value = 1250
```

A related error on the list is wrong cell references after copying, where formulas end up pointing at the wrong cells. The skill's remedy is to verify all links and use appropriate $ anchoring.